An independent reviewer in Claude Code can simply be a second session. One session writes the code, say a rate limiter. Another session, opened in the same checkout, reviews the result, for example `@src/middleware/rateLimiter.ts`, without having watched it being written. There are two ways to get the findings back to the author: paste them into the first session yourself, or ask the reviewer session to send them.